**Self-test: which Inference hooks errors move the circuit breaker?**

In Claude Enterprise Inference hooks, sustained failures attributable to the organization's AI security server trip a circuit breaker that stops enforcement. For each case, name the error and say whether it counts. Assume that verdicts are being enforced.

1. The server answers with a redirect.
2. The server answers 200 with a 70 KiB body.
3. The endpoint URL's host is `localhost`.
4. The endpoint's hostname resolves to a private address.
5. The URL uses a port other than 443.
6. The verdict doesn't arrive within the configured timeout.
7. Something fails inside Anthropic's systems.

**Answers**

1. `DlpWebhookStatusError`, which covers any status other than 200. It counts.
2. `DlpWebhookResponseError`, because the body exceeds 64 KiB; an invalid verdict gives the same error. It counts.
3. `DlpWebhookDisallowedAddressError`, as for a private or internal IP address or an IPv6 address. It counts.
4. `DlpWebhookTransportError`. It doesn't count. Failed DNS lookups, refused or reset connections, failed TLS handshakes and network problems on Anthropic's side can appear under this type too.
5. `DlpWebhookBlockedError`, used when the URL isn't `https://` on port 443 or can't be parsed. No request is sent, and it doesn't count.
6. `DlpWebhookTimeoutError`. It counts.
7. `DlpWebhookRelayError`, the only `relay_error` here; the other six are `webhook_error`. The server usually wasn't contacted, and it doesn't count.

In shadow mode, where denials block nothing, no error counts. **Failures per minute** on the endpoint health panel adds up every failure, so repeated case 4 errors raise it while **Circuit breaker tripped** stays empty. A reading of zero proves little, because the best-effort panel also shows zero failures when Anthropic can't read its counters.